**Skills API: which methods are valid once an ID is at the end of the URL?**

`GET` and `DELETE`. The Claude Skills API has two paths that point at a single item, and each accepts that pair.

With `/v1/skills/{skill_id}` you are addressing a whole skill: `GET` runs GetSkill and returns its details, while `DELETE` runs DeleteSkill. With `/v1/skills/{skill_id}/versions/{version}` you are addressing one version of that skill: `GET` runs GetVersion and `DELETE` runs DeleteVersion.

Check which of the two paths you have built before sending a `DELETE`, since the shorter one targets the skill and the longer one targets only the named version. Creation happens elsewhere, with `POST` to `/v1/skills` or `/v1/skills/{skill_id}/versions`. The Skills API is out of beta, so no beta header is needed.